An engineering firm moves its CAD-assistant agent from a small test display to a large, high-resolution one. Requests to the Claude API start failing as soon as the first screenshot goes out. The developer had assumed the library would shrink captures automatically.

The computer toolset, in beta in Anthropic's Python and TypeScript SDKs, doesn't resize images. The API rejects any image that exceeds the model's limits, so an oversized capture fails there. The `screenshot` and `zoom` tools each return a `BetaScreenshotResult`, which Claude reads as one image block. Sizing those images is a job for the driver, the developer-supplied code that operates the desktop. Have the driver bring each `screenshot` and `zoom` image within the limits of the model in use before returning it.